`evaluated_permission: "allow"` on an `agent.custom_tool_use` event in Claude Managed Agents means that the call is yours to run. It does not mean that the call already ran. A custom tool is one that your application handles, so after seeing `"allow"` your code executes the tool and sends the result back in a `user.custom_tool_result` event.